Estimating the cost of reading cached prompt tokens begins with identifying the Claude model, because three different rates exist. The lowest share of base input price, 2.5%, goes to Claude Fable 5.2, Claude Fable 5.1, Claude Mythos 5.2 and Claude Mythos 5.1. A 5% share applies to Claude Opus 5.6, Claude Opus 5.5, Claude Sonnet 5.6 and Claude Sonnet 5.5. Models outside those two groups, Claude Opus 4.5 among them, are billed 10% for a prompt caching read.